Priya has just started contributing to Anthropic's Python SDK for Claude Agent, and she notices that each release comes with written notes on what changed. She wonders whether the project keeps reusable instructions for producing those notes, and where she could read them.

The anthropics/claude-agent-sdk-python GitHub repository has such a file: a custom command stored at `.claude/commands/generate-changelog.md`. The block of settings at the top of the file, its frontmatter, states the purpose in one line:

```
description: Generate changelog for a new release version
```

Below the frontmatter, the file holds plain-language instructions to Claude that begin, "You are updating the changelog for the new release." By opening that path, Priya can read exactly what Claude is asked to do with CHANGELOG.md when a new version is prepared.